**Who sends the traceparent header on Claude requests from TypeScript?**

*I assumed that creating a `TracerProvider` from `@opentelemetry/sdk-trace` handles header propagation automatically, so `@anthropic-ai/sdk` would send `traceparent` with no extra work. Right?*

That assumption is wrong for this class. `TracerProvider` from `@opentelemetry/sdk-trace` does not register a propagator, the OpenTelemetry component that writes trace information into request headers. The Anthropic TypeScript SDK relies on the globally registered propagator to send the `traceparent` and `baggage` headers, so registering one is your job. Call `propagation.setGlobalPropagator(...)` next to your provider setup:

```typescript
import { propagation } from "@opentelemetry/api";
import {
  CompositePropagator,
  W3CBaggagePropagator,
  W3CTraceContextPropagator,
} from "@opentelemetry/core";

propagation.setGlobalPropagator(
  new CompositePropagator({
    propagators: [new W3CTraceContextPropagator(), new W3CBaggagePropagator()],
  }),
);
```